A research director signing off on a long stock report wants to know whether each part is the right length and which parts deserve her closest read.

The initiating-coverage skill's Task 5 checklist, in anthropics/financial-services, marks two parts as critical: Projection Assumptions at 2,000-3,000 words and Scenario Analysis at 1,500-2,000. The remaining word targets that Claude checks are:

- Investment Thesis, Company Description, Growth Drivers and Valuation Methodology: 800-1,200 each
- Financial Analysis: 1,200-1,800
- Management Bios: 1,000-1,400, or 300-400 per executive for 3-4 executives
- Products & Services: 700-1,000
- Risk Assessment: 600-900

A part that misses its range leaves a checklist item unchecked, and the skill tells Claude to fix it before delivery.